**`begin`...`ensure` for transport cleanup**

`begin`...`ensure` gives a Ruby Model Context Protocol (MCP) client proper cleanup. The transport, which is the client's connection to the server, should always be closed when the client is done, and the client should also handle server disconnections. In the Ruby client from the "Build an MCP client" tutorial, the `ensure` clause calls `cleanup`:

```ruby
begin
  client.connect_to_server(ARGV[0])
  client.chat_loop
ensure
  client.cleanup
end
```

The API key check and the top-level `rescue` are omitted from this excerpt.